**Q: Claude Code took my refactor in the wrong direction over the last few prompts. I never saved any kind of restore point. Is there still an undo?**

There is, and you didn't need to prepare anything. Claude Code takes a checkpoint automatically at every prompt you send, so earlier points in the session are available to go back to. Run this inside the session:

```
/rewind
```

It rolls you back to an earlier checkpoint, undoing what Claude did after that point.

Committed work is the exception. If the unwanted changes have already gone into a Git commit, `/rewind` isn't the tool to reach for; undo them with an ordinary `git revert`, the same way you would for any other commit.